**Feature limits of the V2 session API**

The V2 session API of the TypeScript Agent SDK, last included in 0.2.x, does not support every feature of V1, the `query()`-based SDK interface. Two things require V1: session forking, which is the `forkSession` option, and some advanced streaming input patterns. Code that uses `unstable_v2_createSession` or `unstable_v2_resumeSession` therefore has no V2 equivalent for those features. V2 itself was removed in Agent SDK 0.3.142 and is no longer supported.